Admin API requests on Claude Platform refuse the `anthropic-workspace-id` header. That header carries a workspace ID (`wrkspc_...`) and is otherwise required whenever a Claude API key is scoped to the whole organization. The refusal takes precedence over the requirement, so the two cases for an organization-scoped key differ:

- On a Messages request to `https://api.anthropic.com/v1/messages`, the header must be included.
- On an Admin API request, the header must be left off.